# Briefing: Public-Sector, Clinic and Nonstandard Practices in the Corporate-Legal Interview

**Subject.** The `/cold-start-interview` skill of the corporate-legal plugin in Anthropic's `anthropics/claude-for-legal` repository builds a practice profile for each user. This briefing covers users who work outside a typical firm or legal department.

**The menu.** Claude offers five practice settings: Solo / small firm (no hierarchy), Midsize / large firm, In-house, Government / legal aid / clinic, and "My practice doesn't fit any of these."

**Baseline.** In-house, midsize-firm and large-firm users receive the escalation chain question as designed in Part 1, the company profile.

**Legal aid and clinics.** The skill steers these users toward a supervision model. Claude asks who supervises and when a matter goes up to the supervising attorney.

**Government.** Although it shares a menu option with legal aid and clinics, government has its own branch: the escalation question is adapted to the approval chain inside the agency or office.

**Everything else.** The skill names international arbitration, public international law, amicus-only work, academic consulting, pro bono panel work, tribal court, military justice and maritime as examples of practices that the standard categories assume away. For such users, Claude is told to invite a description in their own words: what they do, who for, in what jurisdictions and forums, and what the work looks like. Claude builds the profile from that free-form account, skips or adapts questions that don't apply, and flags each template field as filled, adapted, or left empty because it doesn't apply.

**Rationale.** In the skill's words, "A profile built from a forced fit is worse than a sparse profile built from what's actually true."